Some files in Claude Design projects cannot be held by a claude.ai artifact. A member starting an organization-wide migration can choose to publish projects without such files in cases where nothing else prevented publishing them whole. The Compliance API (`GET /v1/compliance/activities`) marks that choice by setting `omits_unsupported_files` to true on the `design_systems_migration_started` activity. In every other case the flag is missing, as it also is on activities that predate it. A missing flag does not prove that all files were carried over, since other kinds of omission go unrecorded there.